**What the generated description of a code chunk looks like**

"This chunk contains the module documentation and initial struct definition for a differential fuzzing executor." That sentence opened a 76-token answer recorded in the Claude Cookbook contextual retrieval guide, published September 13, 2024, and produced by the Claude model configured there as `MODEL_NAME`. The answer went on to name the `DiffExecutor` struct and to say that the chunk establishes the core data structure and imports. A short text of this kind, stating a chunk's contents and its place in the whole file, is called a situating context.